Slicing a model takes a long time in a 3D-printing shop's quoting assistant, while checking filament prices is instant. Claude often requests both in one turn on the Messages API. The developer knows that answers to simultaneous tool requests belong in one user message, and cannot see how that squares with a job that is still running.

Async tools, an optional Claude Platform feature for slow custom tools, adjust the rule. A `tool_result` block is the answer returned for a `tool_use` request. With async tools, the single-message rule applies to each call's first `tool_result` block. The first block for the slicing call and the price result therefore go together in the next user message. Later `tool_result` blocks from the slicing call, which is still running, go in later messages.

Splitting those first blocks across separate user messages is the formatting mistake that reduces parallel tool use.